Claude Code can alert you on your desktop or on your phone, depending on the session. Desktop notifications come from local sessions, and phone pushes need Remote Control or a cloud session. Both are sent by the `PushNotification` tool. Local sessions that run on Amazon Bedrock, Claude Platform on AWS, Google Cloud's Agent Platform, or Microsoft Foundry lack this tool by default.